An engineering lead is picking a language model for a Korean-language character app and wants to hear why another company in the same position chose as it did. WRTN, a consumer AI aggregator in South Korea and Japan, selected Claude and gave two reasons in Anthropic's case study.

The first was natural engagement with users, particularly in Korean. Djay Lee, WRTN's CPO and co-founder, said: "Claude has a more natural Korean tone and emulates human language better, understands intent, and knows how to speak sentimentally." The second was prompt adherence: in WRTN's view, Claude followed prompts more strictly than other models, which made it ideal for character-based interactions. The engineer records both points as WRTN's own assessment.